Two colleagues at a logistics company want more oversight of Claude Code, for different reasons. Amara is new to the codebase and wants to see each change and command before it happens. Ben is about to restructure the routing module and keeps typing "don't change anything yet, just tell me your approach."

Claude Code's permission modes, which set what Claude can do without asking, cover both needs. Amara should choose Manual mode, in which Claude asks before file edits and before shell commands, so she approves the work step by step. Ben should choose Plan mode, in which Claude explores and proposes a plan before starting the work. He can read the proposed approach to the routing module first, without repeating his warning in every prompt.